**Memo requesting approval to evaluate Claude Mythos 5.1**

To: Engineering budget committee

We ask for approval to apply for access to Claude Mythos 5.1 and to fund a short trial.

*Eligibility.* Only organizations verified through one of Anthropic's verification programs can use this model. The Cyber Verification Program is one such program. We request access by applying to the program that covers our use case, and the trial cannot begin until we are verified.

*What we would get.* Claude Mythos 5.1 is the same model as Claude Fable 5.1, made available to verified organizations, with matching specifications and pricing.

*Cost.* Base prices are quoted per million tokens (MTok), input first and output second:

| Model | Input / output per MTok |
| :-- | :-- |
| Claude Mythos 5.1 | $10 / $50 |
| Claude Fable 5.2 | $8 / $40 |
| Claude Opus 5.6 | $4 / $20 |
| Claude Sonnet 5.6 | $2 / $10 |
| Claude Haiku 5.5 | From $0.10 / $0.50 |

Claude Mythos 5.1 is the most expensive of these five. A trial of 20M input tokens and 2M output tokens would cost $200 plus $100, or $300 at base rates. The Batch API discounts input and output by 50%, which brings the same volume to $150.

*Lifespan.* The model was released on September 1, 2026. Its status is Active (verification required), and retirement will come no sooner than September 1, 2027.

*A newer option exists.* Claude Mythos 5.2 is now the current Mythos model. A migration guide covers what changes from Claude Mythos 5.1 to Claude Mythos 5.2, and we propose reading it before we commit to the older version.